The owner at a regional grocery chain turned off the **Enable Claude Tag in Slack** default, yet Claude still replies throughout the stores workspace. Workspaces and channels that store their own `enabled` value of `true` don't follow the default.

The remaining step is an audit of every channel and workspace with the Claude Tag API (beta, Claude Enterprise organizations only). On each workspace and each unapproved channel that stores `true`, clear `enabled` by setting it to `null`, which restores inheritance. Approved channels keep their `true`. In Python, with the Enterprise Admin API key in `ANTHROPIC_API_KEY`:

```python
client = anthropic.Anthropic()

client.beta.organization.claude_tag.slack_workspaces.update(
    "slws_011CZkZnWa7xPc3uJfZe5LgT",
    settings={"enabled": None},
)

client.beta.organization.claude_tag.slack_channels.update(
    "slch_011CZkZmRt4vNq8sHbYw2KdX",
    settings={"enabled": None},
)
```

Leaving `enabled` out of the request would keep the stored value.